A trainee at a family office asks two separate questions about a client's private portfolio: is too much riding on one manager, and which fund is most likely to ask for cash next?

The alts-brief skill in Anthropic's Claude for Financial Advisors plugin has a flag for each. The concentration flag points out any single manager, strategy or vintage year that makes up an outsized share of the alts book, meaning the household's alternative investments. The unfunded concentration flag names the fund holding the largest share of remaining unfunded commitment, the money pledged but not yet called. The skill describes that fund as the likeliest origin of the next capital call and the one to watch against the household's cash. The first flag answers the trainee's first question, and the second answers the other.